**ID validation that rejects real projects**

A client that accepts only IDs shaped like `claude_proj_01KGp4eZNug9ri4kE35RSppq` would drop valid projects from a Claude Enterprise organization. That shape belongs to classic claude.ai projects, while projects in the new projects experience, where Claude coordinates work in one ongoing conversation, have IDs starting with `chan_`. Passing the string through unparsed works, because the Claude Compliance API's chat, file, and project endpoints that read a project by ID take both. When code needs the kind, it should ignore the prefix and read `is_coordinated`.